An on-call engineer built an MCP server for the company's incident tracker and exposed incidents as a resource. Whenever anything changes, the server sends `notifications/resources/updated`. The agent on the other side learns only that a URI changed, whichever service was hit and however serious the incident was.

The limit lies in the Model Context Protocol's existing notifications. `notifications/resources/updated` and the `list_changed` family say that a URI or a list changed and nothing more: they take no subscription arguments, have no payload schema and carry no payload. A statement such as "a P1 incident was created for service X" can't be expressed with them.

MCP Events, an official extension in Beta (`io.modelcontextprotocol/events`), can express it. The engineer defines an event type whose `inputSchema` describes the subscription arguments and whose `payloadSchema` describes the data delivered, and the client subscribes with arguments for the priority and service it cares about.